An online auction house lets bidders tell an assistant on `claude-opus-5-6` what to bid, and the replies stream through the Claude API. The developer's loop submits bids as soon as the connection goes quiet, which is risky because a bid can't be withdrawn.

The bid tool uses strict tool use: `strict: true` on its definition makes Claude's inputs follow its JSON Schema. That guarantee applies when the stop reason is `tool_use`, so the loop needs two checks before it runs anything. First, the stream must have ended with `message_stop`. Second, the stop reason must be `tool_use`. If the stream finished with some other stop reason, or with an `error` event, the final call might be incomplete. In that case the loop submits no bid from the response, including calls whose blocks already closed.